# Worked example: Claude Code defaults on a new laptop

Priya is setting up Claude Code on a new machine. She has four wishes: always begin on Sonnet 5 with more effort than usual, let Claude Code look at her shell configuration without a prompt, follow stable releases, and clear out old session data. She saves this as `~/.claude/settings.json`:

```json
{
  "model": "claude-sonnet-5",
  "modelSettings": {
    "claude-sonnet-5": { "effortLevel": "xhigh" }
  },
  "permissions": {
    "allow": [
      "Read(~/.zshrc)"
    ]
  },
  "autoUpdatesChannel": "stable",
  "cleanupPeriodDays": 20
}
```

**Model and effort.** The `model` key starts each of her sessions on Sonnet 5. That model's default effort level is `high`, and the `modelSettings` entry for `claude-sonnet-5` raises it to `xhigh`. Priya has two other ways to set effort. The `/effort` command saves a level per model. The `--effort` flag covers a single session, which suits a one-time job where she wants a different level.

**The shell file.** An allow rule pre-approves an action. Her rule `Read(~/.zshrc)` means Claude Code can read her `.zshrc` without asking her first.

**Updates and cleanup.** With `autoUpdatesChannel` set to `stable`, Claude Code takes its updates from the stable channel. The value `20` for `cleanupPeriodDays` is a number of days: session transcripts and other local session data older than 20 days are deleted. If Priya later wants to reread a transcript from a month ago, that setting will already have removed it.